**Flexible enum on the model param**

A flexible enum was added to the model param of the Anthropic TypeScript SDK (anthropic-sdk-typescript) in version 0.5.7, released on 2023-07-19. The model param names the Claude model that a request uses, and an enum is a type that lists named values. A separate, later change in version 0.17.0 (2024-03-06) added an enum to the model param for messages.